Intermittent 400 errors hit a real-estate scouting agent on Claude Fable 5.2 at the moment it gains a mortgage calculator. Ordinary text notices sent at the same spot go through, which makes the failure look random.

The pattern comes from a placement rule in the Claude API. A `role: "system"` message that carries a tool change, such as a `tool_addition` block announcing a new tool (beta `mid-conversation-tool-changes-2026-07-01`), must follow a user message. The turn that returns a `tool_result` counts as one.

The failing requests place the announcement right after a paused assistant turn that ends in a server-tool result. In that position a text-only system message is accepted, but a tool change returns a 400. The agent should resume the paused turn first and send the `tool_addition` block later, once a user message is there for it to follow.